Someone who wants to run a task such as a market sizing analysis from the web or from a mobile device does so through remote sessions, provided their plan offers them, which is something to check beforehand. On a computer, the Claude Desktop app gives access to the same workspace. That workspace in Claude is called Cowork, or Claude Cowork.